Possible keyword cannibalization, URL swaps and unhelpful duplicate landing pages can all be investigated with query-by-page evidence from Search Console, meaning data that breaks queries down by page. The skill built for that investigation is `gsc-page-query-overlap`, one of 12 read-only skills in Google Search Console – Automations.app, a plugin listed in the Claude marketplace on claude.com.